Players of a text adventure keep a single campaign going for hundreds of turns, with Claude as the game master. When the history nears the context window limit, the developer's own script chops off the oldest turns, and the plot loses its beginning. Server-side compaction on the Claude API is made for conversations that regularly get close to that limit. It automatically summarizes the earlier parts of the conversation on the server, which lets the campaign continue past the context window limit. It is also the primary context management strategy for long-running conversations and agentic workflows. The developer should check two conditions before switching. Compaction is in beta, and it is available for Claude 4.6 and later models and for Claude Mythos Preview, so the game needs to run on one of those.